**Q: Which tools does the Base44 connector expose to Claude?**

Five tools are named on the Base44 connector's listing in the claude.com marketplace:

```
create_base44_app
edit_base44_app
list_user_apps
list_entity_schemas
query_entities
```

Going by their names, three concern apps and two concern entities. The app tools are `create_base44_app`, `edit_base44_app` and `list_user_apps`, while `list_entity_schemas` and `query_entities` refer to entity schemas and entities. The listing gives only the names of these five tools, with no parameters or individual descriptions. It does describe the connector as a whole, saying that it lets you create, edit and manage Base44 apps directly from Claude, query your app's data and update entity schemas.